After a background task ends in the Python Agent SDK, code usually wants to know the outcome, a short account of the result, and where the output was written. Those are the `status`, `summary`, and `output_file` fields of `TaskNotificationMessage`. The outcome is one of three `TaskNotificationStatus` values: `"completed"`, `"failed"`, `"stopped"`. Identifiers come in `task_id`, `uuid`, and `session_id`. Check `tool_use_id` and the `TaskUsage` value in `usage` for `None` before using them, since both are optional.

```python
if isinstance(message, TaskNotificationMessage) and message.status == "failed":
    print(message.summary, message.output_file)
```